Calling `.asResponse()` on a request in the Anthropic TypeScript SDK gives you the raw `fetch()` `Response` at the moment the headers of a successful response arrive. The SDK leaves the body unread, which lets you apply your own parsing or streaming logic. An error status makes the method throw an `APIError`.

```typescript
const client = new Anthropic();

const response = await client.messages
  .create({
    max_tokens: 1024,
    messages: [{ role: "user", content: "Hello, Claude" }],
    model: "claude-opus-5-6"
  })
  .asResponse();
console.log(response.headers.get("X-My-Header"));
```